Repeating the same small corrections after each feature Claude implements is the sign that an existing project needs its own custom check-and-fix cycle, and the work begins with a written list of everything done each time. A new project starts instead from a plain-English best-practices description, written as if for a new teammate's first day. Both pieces of advice come from Delba de Oliveira's Claude Code article on verification loops, dated July 22, 2026.